Kenji writes onboarding pages for two groups. The data team works in a standardized devcontainer where the project always lives at `/workspaces/etl`. The mobile team clones wherever each person likes. He wants a click to start Claude Code in the right project for both groups.

Claude Code deep links, URLs beginning with `claude-cli://open`, offer a parameter for each case. `cwd` suits a link whose users all have the project at the same absolute path, as in a standardized devcontainer or VM image. `repo`, a GitHub `owner/name` slug, suits a shared link where each person clones to a different location:

```text
claude-cli://open?cwd=/workspaces/etl
claude-cli://open?repo=acme/mobile-app
```

Kenji gives the first link to the data team and the second to the mobile team.